**Q: So if I'm reading this right, Claude isn't supposed to fill in a reasonable-looking price or date when it rewrites my site with the seo-ai-visibility skill, even if the page would be stronger for it?**

Correct. The honesty rule in the content rewrite guide of the seo-ai-visibility skill, part of Anthropic's small-business plugin, instructs Claude: "Never write a fact the owner has not confirmed." The reason it gives is that rewriting is not inventing. The guide acknowledges the temptation you describe. Specific detail is what makes a page work, and that creates constant pressure to fill gaps with plausible numbers. The rule covers any fact the business owner has not confirmed, however plausible it looks.